**Streaming vs. batches for long Claude API jobs when I can't trust the connection to stay up?**

The Message Batches API is the one that addresses this risk. Both it and the streaming Messages API are recommended for long-running requests, particularly those over 10 minutes, but batches change how the result reaches you: you poll for it. Since you check back for results rather than holding one connection open for the whole job, an uninterrupted network connection isn't required. Networks differ in reliability, and on an unreliable one, polling through the Message Batches API helps you manage the risk of network issues.